**MCP connector in a Claude plugin**

An MCP connector is the piece of a Claude plugin that gives Claude access to the developer's product or data. The connector points at an MCP server, and the developer is the one who builds and hosts that server. A plugin should include a connector when Claude needs to reach the product or its data; a plugin without one can still be complete.